Code execution in the Claude API is free when the same request includes web search or web fetch, meaning `web_search_20260209`, `web_fetch_20260209`, or later versions. Standard token costs still apply, but code execution adds no charge. The waiver covers two kinds of code: what runs behind dynamic filtering, where Claude filters web results before they enter the context window, and whatever Claude runs directly. Requests without those tools are billed at standard code execution pricing.